Anthropic's transparency log for Access Transparency events gives an organization a cryptographic way to check its event history on Claude Platform. The Compliance API serves signed checkpoints, which are short statements that commit to the log's contents, along with Merkle proofs. With these, the organization can verify that no event was removed or altered after it was committed to the organization's log. The feature is in beta, so its endpoints and response shapes can change during the beta period.